**Does `/output-style` only work in an interactive Claude Code terminal?**

*I've always assumed switching styles meant sitting at my terminal. I run a lot through the Agent SDK and sometimes check in from my phone. Am I stuck?*

You aren't, provided you're on Claude Code v2.1.269 or later. The `/output-style` command, which switches the instructions that set Claude's role, tone, and response format, also runs in non-interactive mode and in Agent SDK sessions. It's available from the mobile app or the web through Remote Control too. There is one limit to plan around: through Remote Control you can list and select only the built-in styles, so a custom style you wrote yourself won't be selectable that way.